Something puzzled Rafael, an operations analyst at a travel agency. A container of agent memories on Amazon Bedrock showed a recent last-changed time, yet the only thing anyone remembered doing that week was retiring it.

The timestamps come from the `anthropic_beta_bedrock_memory_store` data source in the Anthropic Terraform provider, which retrieves a memory store, a named container for agent memories. It has three read-only time attributes, all Strings. `created_at` is when the memory store was created. `archived_at` is when it was archived, and it is null if the store hasn't been archived. `updated_at` is when it was last changed.

Archiving the store sets `updated_at` too, but only the first time, which accounts for what Rafael saw. To test whether a store is archived, he checks `archived_at`:

```hcl
data "anthropic_beta_bedrock_memory_store" "trips" {
  memory_store_id = "memstore_..."
}

output "is_archived" {
  value = data.anthropic_beta_bedrock_memory_store.trips.archived_at != null
}
```